**The container ID in a `pause_turn` continuation**

The ID of the `container` is an extra item to send when continuing a Claude Messages API response whose `stop_reason` is `pause_turn`, the value for a server-tool loop that reached its iteration limit. If the paused response includes a `container`, returning its ID in the next request lets the turn keep its files. The mechanism is the code execution tool's container reuse. A paused response with no `container` has no ID to send.